**Q: Adding a new tool to my Claude agent this sprint. How do I tell whether it made things better or quietly worse?**

Measure it with an eval, which is a set of input examples, a way to run your app on each one, and a way to grade each output. Adding a tool is one of the typical reasons to build one, along with migrating to a new model and rewriting a prompt. In each case something is about to change and you need evidence of whether the change helped. The command for building one is:

```
/claude-api build-eval
```

It interviews you about what you want to measure and works toward an eval that you can run against your app. The intended standard is an eval that could inform a decision to deploy.